**Q: Some of our people want a personal agent that handles their email and also pulls in web search results. What's a sensible default?**

Anthropic Deputy CISO Jason Clinton uses this example in "Zero risk isn't the job: a CISO's guide to agentic AI." He calls it an excellent default to let the agent create draft emails only, never sending them externally and automatically without human review. His broader advice is to keep connectors, which determine the systems an agent can reach, on the corporate side of the corporate/production data boundary. If connectors access information from untrusted sources, human review should be required for any destructive or one-way decision. Data that must cross the boundary should go through DLP (data loss prevention) or DSPM (data security posture management) controls.